A second investigation of a security alert, taken along a different path on a different day, sometimes turns up what the first one missed. For that reason Anthropic accepts non-determinism, meaning that identical alerts may be handled in varying ways, and counts it as a feature. Traditional security tools, by Anthropic's account, regard such inconsistency as a bug. The Anthropic platform that takes the opposite view is CLUE, short for Claude Looks Up Evidence.